It is easy to assume that keeping tool execution, files, and network egress on your own hosts changes how a Claude Managed Agents session is classified for retention. It does not. A session served by your own worker in a self-hosted sandbox, a beta feature, remains a stateful resource with a transcript that persists until you delete it. Such a session is not eligible for zero data retention (ZDR), and self-hosted Managed Agents under Legacy ZDR is the only case excepted from that rule.